**Q: I usually bundle performance work into one big patch. Any reason not to do that with latency changes to a Claude API app?**

Yes. With one diff per change you can tell each change's effect apart, and you can revert one without touching the others. Tag every diff with its evidence status:

- **measured**: the change was timed and also checked on the project's eval for quality.
- **proposed**: the change is a suggestion, which any edit remains until it is measured.
- **quality not checked**: the change was timed at most, with no eval result behind it.

The tags let a reviewer see which speedups are backed by a quality check. If you are doing the work for someone else, commit only when they say so.